**Prefill-dependent code and model retirement**

An application that ends its Messages API requests with its own `assistant` text (a prefill) can't carry that habit to the models recommended in place of Claude Opus 4.5 and Claude Sonnet 4.5, since those replacements reject prefills. How soon this matters depends on where the model runs. Partner-operated platforms decide their retirement schedules themselves. On platforms that Anthropic operates, the retired model is Claude Sonnet 4.5, so all requests to it fail there, and the deprecated one is Claude Opus 4.5.